The ledger import at a toy manufacturer accepts one line per cost code, so a developer wrote a loop that sums per-project Claude costs before uploading. The Usage and Cost Analytics API can return the merged rows itself.

When a report is grouped only by a project tag (a key-value label on a claude.ai project), projects sharing a value fall into one row. In the Python SDK, the argument to `client.beta.organization.analytics.cost.list` is:

```python
group_by=["tags.claude_project[cost_code]"]
```

Suppose two projects tagged `CC-4410` cost $864 and $300. They come back as a single row of $1,164 USD. Everything without a value merges too: $500 of usage outside any project plus $150 from an untagged project produce one `null` row of $650 USD. The import needs a way to handle that `null` row. These reports are for Claude Enterprise organizations only and are in beta (header `analytics-usage-cost-2026-08-24`).